Claude's own account is how Claude Tag, Claude in a team's Slack channels, works in every connected tool other than GitHub. Having a separate account lets the organization see what Claude did in that tool's logs and cut off its access without touching anyone else's. Setting it up follows four steps: give Claude an email address, add it to the tool as a member, sign in as Claude to create an API key, and add that key as a connector. Each tool should be finished end to end before the next one begins.